**Must I always send Claude the entire ticket thread, or is there a way to find out how little text the router can get by on?**

You can measure it. The criterion is prompt efficiency, which assesses how well Claude performs with minimal context, and it applies in situations where minimizing token count is crucial. Run your test tickets with varying amounts of context and record routing accuracy at each level. The goal is at least 90 percent accuracy when Claude sees just the ticket title and a brief description. That 90 percent is a target to test against on your own tickets, and the comparison across context levels shows what trimming the input does to accuracy.